**`acceptEdits` mode in JetBrains IDEs: a security risk**

`acceptEdits` is a Claude Code permission mode that approves most edits inside the working directory without asking, except in protected paths. When Claude Code runs in a JetBrains IDE under this mode, it may be able to modify IDE configuration files that the IDE can execute automatically. That possibility may raise the risk of using `acceptEdits`, and it may allow Claude Code's permission prompts for Bash execution to be bypassed.